**`Sandbox is required`**

`Sandbox is required` appears when Claude Code refuses commands because Bash sandboxing, the sandbox around Claude's shell commands, failed in a session that requires it. Having the `sandbox.failIfUnavailable` setting on is one way a session comes to require it. Find the reason in the error message, written after `but failed to initialize:` or after `stopped being available in this session:`. Fix that reason, then restart Claude Code.